# Decision guide: a remote or local MCP server for Claude

An MCP (Model Context Protocol) server connects Claude to your product or data. One of the first planning choices is where that server runs.

| | Remote server | Local server |
| - | - | - |
| Runs on | Infrastructure you host | The user's computer |
| Reach | Reachable over the internet, and Claude connects to it from every Claude app | Can be packaged for the Claude desktop app as a desktop extension with MCPB |

**Pick remote when you want people to use it across Claude's apps.** A remote server takes connections from claude.ai, Claude Desktop, Claude mobile, Cowork, and Claude Code, all of which share the same connector infrastructure.

**Pick remote when you plan a directory listing.** Remote is the recommended kind of server for listing in the directory.

**Pick local when the server should run on the user's own machine.** To deliver it to the Claude desktop app, package it as a desktop extension using MCPB.

## If you go remote, choose the transport

The transport is the way Claude and your server pass MCP messages to each other. Build on Streamable HTTP, the transport that the MCP specification defines for remote servers. The legacy HTTP+SSE transport also works with Claude, but it is being deprecated in favor of Streamable HTTP.

## Getting help with the build

Anthropic's official `mcp-server-dev` plugin, found in the `anthropics/claude-plugins-official` repository on GitHub, installs into Claude Code. It guides you interactively as you build, test, and package an MCP server, and it draws on the Claude docs as its reference.